A developer who wants an MCP server to show a pick-one list, a confirmation prompt or a progress bar inside the chat can start from ready-made HTML. Bare-bones scaffolds for those widget shapes, intended to be copied and then filled in, are kept at `plugins/mcp-server-dev/skills/build-mcp-app/references/widget-templates.md` in anthropics/claude-plugins-official on GitHub. That file is the widget-templates reference of `build-mcp-app`, the `mcp-server-dev` skill that adds interactive UI widgets to MCP servers.